**Q: What goes in the URL that an MCP client opens for the user's login?**

A: In Model Context Protocol (MCP) authorization over HTTP, the client needs a client ID that the authorization server accepts. It then opens a browser at the `authorization_endpoint` from that server's metadata. The request includes a PKCE `code_challenge`, whose verifier follows later in the token request, and the `resource` parameter (RFC 8707), set to the MCP server's URL. A typical request, with line breaks added only for readability:

```http
GET /authorize?response_type=code
    &client_id=https%3A%2F%2Fapp.example.com%2Foauth%2Fclient-metadata.json
    &redirect_uri=http%3A%2F%2F127.0.0.1%3A8090%2Fcallback
    &scope=mcp%3Atools
    &resource=https%3A%2F%2Fyour-server.com%2Fmcp
    &code_challenge=E9Melhoa2OwvFrEMTJguCHaoeK1t8URWbuGJSstw-cM
    &code_challenge_method=S256
    &state=af0ifjsldkj HTTP/1.1
Host: auth.your-server.com
```

The authorization server returns `state` in its redirect.